Suppose each user of Claude Desktop on third-party (3P) needs a personal folder to work in and a shared reference folder to read but not change. Two object entries express this: one for `~/Documents/Claude` left at the default read/write mode, and one for `/Volumes/Shared/Reference` marked read-only. Shell commands in Code sessions other than SSH remote sessions are not bound by the read-only mark. The administrator sets this value for `allowedWorkspaceFolders` in the managed configuration:

```json
[{"path": "~/Documents/Claude"}, {"path": "/Volumes/Shared/Reference", "mode": "ro"}]
```